**Q: We already describe our APIs with OpenAPI. I gather that `/list-services` in the Claude Tag gateway sample is a convention and not the only way to tell the model what's there. True?**

True. The README of anthropics/claude-tag-wif-gateway-sample calls the discovery route one useful pattern and says an OpenAPI spec is an equally valid shape. In the sample, `GET /list-services` returns the services that the calling agent's principal (the identity its token maps to in your system) may use, so the model can learn at runtime what the gateway wraps. For the agent to read it, name the gateway and the route in the custom instructions of the scope whose Access bundle holds the gateway.